**How to add FactSet AI-Ready Data to Claude and check its tool list**

These steps are for a user who wants FactSet's financial data and analytics available in Claude. The connection is offered as FactSet AI-Ready Data, a Claude marketplace listing that works through AI-powered tools.

1. Open the listing at claude.com/marketplace/plugins/factset and confirm that its title is FactSet AI-Ready Data.

2. Compare the description with the work at hand. According to the listing, the connection brings FactSet global prices, fundamental analysis, earnings estimates and research insights into Claude. It names financial analysis, earnings estimates and investment research as the work that this data is meant to enhance, and it calls the data trusted and institutional-quality.

3. Read the list under the heading "Tools." Two names end in "Prices": FactSet_GlobalPrices and FactSet_BondPrices. Four others to look for are FactSet_Fundamentals, FactSet_EstimatesConsensus, FactSet_Metrics and FactSet_Macroeconomics.

4. Find the screener tools, of which there are two. One is FactSet_CompanyScreener and the other is FactSet_FundsScreener. A third name, FactSet_FundsETF, also mentions funds, but it is a separate tool from the funds screener.

5. Select "Add to Claude." This button is how users add FactSet AI-Ready Data, and the listing notes that it opens in a new tab.